Hookify's writing-hookify-rules skill (anthropics/claude-plugins-official) lists an overly broad pattern among the common pitfalls in writing rules. Its example is a bare three-letter pattern that fires on any word containing those letters:

```yaml
pattern: log    # Matches "log", "login", "dialog", "catalog"
```

The skill's better version is `console\.log\(|logger\.`, which matches either the text "console.log(" or the text "logger." and leaves unrelated words like "catalog" alone.